# Two Uses of Inline Bash: `build-env.md` and `run-checks.md` Compared

Two example Claude Code plugin commands in the plugin-dev plugin's command-development skill (anthropics/claude-plugins-official) declare `argument-hint: [environment]` and pipe the first argument, `$1`, through `grep -E` in inline bash, the syntax of an exclamation mark followed by a backticked command. They do so for different purposes.

| | `commands/build-env.md` | `commands/run-checks.md` |
|---|---|---|
| Example title | Validated Input Command | Environment-Aware Command |
| `allowed-tools` | `Bash(*)` | `Bash(*), Read` |
| Purpose of the `grep` | Accept or reject the argument | Choose a check level |
| Labels echoed | `VALID` or `INVALID` | `FULL` or `BASIC` |
| Configuration file | `config/$1.json` | `config/$1-checks.json` |

The first line below comes from the build command and the second from the checks command:

```markdown
!`echo "$1" | grep -E "^(dev|staging|prod)$" && echo "VALID" || echo "INVALID"`
!`echo "$1" | grep -E "^prod$" && echo "FULL" || echo "BASIC"`
```

The commands also treat plugin files differently. Both reach them through `${CLAUDE_PLUGIN_ROOT}`, the variable for portable plugin paths, but `build-env.md` first tests that its build script and configuration file are present:

```markdown
!`test -x ${CLAUDE_PLUGIN_ROOT}/scripts/build.sh && echo "EXISTS" || echo "MISSING"`
!`test -f ${CLAUDE_PLUGIN_ROOT}/config/$1.json && echo "FOUND" || echo "NOT_FOUND"`
```

By contrast, `run-checks.md` loads `@${CLAUDE_PLUGIN_ROOT}/config/$1-checks.json` and groups its scripts by environment. Its production list holds the full test suite (`test-full.sh`), a security scan (`security-scan.sh`), a performance audit (`perf-check.sh`) and a compliance check (`compliance.sh`). Its non-production list holds basic tests (`test-basic.sh`) and a quick lint (`lint.sh`). Every one of these sits in `${CLAUDE_PLUGIN_ROOT}/scripts/`.